"Prompting best practices" divides Anthropic's prompt engineering advice for current Claude models into three parts. Model-specific guidance explains where a single model behaves differently and what to change in your prompt. General techniques span general principles, output and formatting, tool use, thinking, agentic systems, and capability-specific tips. Migration considerations describe what to change in prompts written for earlier generations. The current models it serves include Claude 4.6 and later models and Claude Haiku 4.5.